**Q: I keep losing track of GoHighLevel leads who wrote to me. Is there anything in the Claude marketplace for that?**

Yes. Lead Follow-Up for GoHighLevel is a plugin from MakeBox that appears in the Claude marketplace, and unanswered leads are its main subject. It does three things in sequence. First, it shows which of your GoHighLevel leads are still waiting for an answer. Next, it prepares a ready message for each of those leads, either an SMS or an email. Finally, it sends only the messages that you approve, so a draft you have not accepted does not go out to the lead.